For a lecture on how automated customer service has changed, a business school instructor wants a practitioner's account in a few stages. Clara Park's description of Delight.ai's agents has three. Early on, she said, they were "plain RAG chatbots." The industry then moved into what she called a "deflection era," when the goal was to keep tickets away from human agents and let AI resolve the simple ones. The third stage came as models got better at tool calling, longer context, and reasoning through multi-step problems, and Delight.ai's agents grew to cover the full lifecycle of a request.

Her example suits a slide: a customer arrives to change a plan, realizes they were overcharged last month, and wants to update a payment method. The agent handles all three in one conversation.